**Java: retry errors surface, and state rides on request options**

Three Claude SDKs simply raise the error when a non-streaming retry after a refusal fails, and Java is one of them, alongside TypeScript and Python. Java code supplies the fallback state through `RequestOptions`:

```java
var builder = RequestOptions.builder().fallbackState(BetaFallbackState.create());
```

Both details belong to the beta client-side refusal fallback feature, which the Java SDK ships as an interceptor called `BetaRefusalFallbackInterceptor`.